**Can I store every Claude citation as one generic "start" and "end" pair and render them all alike?**

Only if you also record which kind of document the citation came from, because the numbers mean different things. With Claude API citations, the document type sets the unit of location:

| Document type | Location unit | Counting starts at |
| --- | --- | --- |
| Plain text | Character index | 0 |
| PDF | Page number | 1 |
| Custom content | Content block index | 0 |

A start value of 1 is the second character of a plain text document, the first page of a PDF, or the second block in a custom content document (one where you supply the list of blocks yourself). PDFs are the only 1-indexed case. In all three formats, the end value is exclusive.